**Estimating thinking tokens while streaming in C#**

A streamed response delivers thinking blocks in incremental pieces called deltas. To get estimated token figures in those deltas, C# developers gained a beta on 2026-05-21, in version 12.23.0 of the Anthropic C# SDK, named `thinking-token-count`. The numbers are estimates and apply to streaming. Unlike that beta, the thinking display setting reached general availability on 2026-03-31 with version 12.10.0.